Dana administers developer tooling for a retail chain. She has pointed a shared proxy at the company's model provider, and she wonders how the proxy is supposed to know which model a given Claude Code request wants.

The answer is in the request. Claude Code sends a model name, such as `claude-sonnet-4-6`, every time. An LLM gateway, the product that sits between Claude Code and the provider, must map each name that developers use to an upstream model.

In most gateway products the mapping is a model list or routing table in the gateway's own configuration, so that is where Dana looks. She lists every Claude model name that Claude Code will request, including its background model, and gives each one an upstream model in the gateway's routing configuration.